**"Shorter, but don't drop anything"**

That request, made about a Claude-powered meeting-notes app, balances two goals against each other. Marking each output pass or fail at a fixed cutoff would discard how the two goals trade off across cases. A reported score along a range keeps that information and still allows a cutoff to be added afterward. For preferences of this kind, the build-eval workflow favors a continuous measure over a hard pass/fail line.